# Decision guide: Revaluation or Cost Basis Stack Per Wallet in TRES Finance

Two TRES Finance reports cite the same accounting standards in the report catalog of the tres-report-advisor skill (TRES Finance plugin for Claude Code). Both Revaluation and Cost Basis Stack Per Wallet list impairment testing under ASC 350, fair value reporting under ASU 2023-08, and IFRS under IAS 38. The choice depends on the task.

**Choose Revaluation when the goal is mark-to-market journal entries at period end.** It belongs to the Reconciliation Reports category, supports both US GAAP and IFRS standards, and names the IFRS revaluation model (IAS 38) among its uses. Its API type is `REEVALUATION`. Its single raw_data tab reports Cost Basis ($), Fair Market Value ($), Unrealized Gain/Loss ($), Impairment ($) and Impairment Recovery ($), and it includes an Accounting Standard column.

**Choose Cost Basis Stack Per Wallet when the answer has to be lot by lot.** This Cost Basis Report, API type `COST_BASIS_STACK_PER_ACCOUNT`, shows individual tax lots in one raw_data tab of 22 columns. Those include Purchase Date, Purchase Price ($), Original Quantity (T) and Remaining Quantity (T) in token units, Unrealized Gain ($), Impairment ($), Fair Value ($) and Cost Basis Method. Beyond the three standards, the catalog gives it these uses:

- tax-loss harvesting, by finding lots whose unrealized gain is negative
- FIFO/LIFO (first-in-first-out, last-in-first-out) verification
- lot-level audit

**Do not read Cost Basis Stack Per Wallet as a wallet balance.** It shows tax lots rather than the current balance, so its quantities may differ from the Assets UI. The catalog treats that difference as expected.